Marisol runs a small bakery and does her best thinking while kneading dough at five in the morning. She wants to work through next month's menu with Claude, but her hands are covered in flour, and she keeps stopping to wash up, type a sentence and read the reply.

Voice mode in Claude fits this situation. It lets her hold a complete spoken conversation: she says her prompt aloud instead of typing it, and she listens to Claude's spoken response instead of reading it. That makes Claude easier to use when her hands are busy but her mind isn't.

In the Claude mobile app, she taps the sound wave symbol next to the microphone icon, chooses a voice and starts talking. Voice mode is a beta feature available on all plans, and voice conversations count toward her plan's regular usage limits.